A backend developer at a logistics startup wants to ship a release on Friday, but one small library in her dependency list has no license anyone can pin down. She asks the company's counsel whether it can be treated as harmless, since most packages of that kind are permissive.

Counsel runs the check from Anthropic's claude-for-legal GitHub repository, in the ip-legal plugin:

```
/ip-legal:oss-review ~/code/my-project/package.json
```

The oss-review skill tells Claude that when a license cannot be confidently classified, it is to be flagged as "needs review" and not called permissive. The library therefore does not land in the permissive group by default. It appears in the memo's top-of-memo flags as license-unknown, and the skill sends license-unknown packages to an attorney before the dependency ships.